**Can I replay logged agent conversations through batch processing? Some logs have `status: "running"` on tool results.**

Those logs won't go through. A tool result with `status` belongs to async tools, the Claude Messages API feature in which your application reports a slow call as running and delivers the outcome later. Batch processing doesn't support that feature.

Either of two things makes a batched request end with an `errored` result: declaring the wait tool (the tool that Claude calls when it has nothing to do until a result arrives), or having `status` on a tool result. Removing the wait tool from `tools` doesn't rescue a log whose results still carry `status`. Send the async conversations as ordinary Messages requests, and batch only the logs that contain neither.